Structured outputs are a Claude API feature that makes Claude's response follow a JSON schema. The developer supplies that schema with the request, and the answer comes back as JSON in the shape the schema describes. For example, a request can carry a schema with `status`, `data`, `errors` and `metadata` fields, and Claude's response follows that layout.